**Case study: moving a Claude API job from an EKS pod to Lambda**

A team runs a nightly summarization job in an EKS pod. The job authenticates to the Claude API with Workload Identity Federation (WIF), exchanging an identity token for access. The team originally picked the Kubernetes projected-token path because it has fewer configuration steps. Now the job is moving to a Lambda function.

The projected-token path cannot come along, since it works only inside a pod. The replacement is the AWS STS `GetWebIdentityToken` API. It hands back an OIDC token, signed by AWS, that asserts the IAM identity of the caller. The call relies on the workload's ambient AWS credentials, so the new integration also covers EC2, ECS, and EKS if the job moves again.

Two AWS changes come first. An engineer enables outbound web identity federation for the account with a Python boto3 one-liner:

```bash
python3 -c "import boto3; boto3.client('iam').enable_outbound_web_identity_federation()"
```

Next, the engineer allows the function to request tokens by attaching a policy to the IAM role that the Lambda function runs as:

```json
{
  "Version": "2012-10-17",
  "Statement": [
    {
      "Effect": "Allow",
      "Action": ["sts:GetWebIdentityToken"],
      "Resource": "*"
    }
  ]
}
```

These two changes operate at different levels. The first is made for the AWS account. The second is made for a role, so an EC2 instance or ECS task running as some other role would need the same policy attached to that role. What remains is the Anthropic side: an issuer for the account's STS URL, a service account, and a federation rule.